The `type` key on an entry in `container.skills` tells the Claude Messages API where that Agent Skill comes from. `"anthropic"` marks a pre-built Skill with a short ID such as `pptx`. `"custom"` marks an uploaded Skill whose ID looks like `skill_01AbCdEfGhIjKlMnOpQrStUv`. Both kinds fit in the same array, each may set `"version": "latest"`, and the request lists the code execution tool. In Python:

```python
client = anthropic.Anthropic()
response = client.messages.create(
    model="claude-opus-5-6",
    max_tokens=4096,
    container={
        "skills": [
            {"type": "anthropic", "skill_id": "pptx", "version": "latest"},
            {
                "type": "custom",
                "skill_id": "skill_01AbCdEfGhIjKlMnOpQrStUv",
                "version": "latest",
            },
        ]
    },
    messages=[{"role": "user", "content": "Create a presentation"}],
    tools=[{"type": "code_execution_20250825", "name": "code_execution"}],
)
```